Elena administers Claude Desktop on third-party (3P) for an engineering firm. She wants staff to see and approve every website before Claude works on it in their browsers, and reminders to pick the right mode haven't stuck.

With Claude in Chrome, Anthropic's browser extension, Claude asks the user to approve each site outside **Auto mode** and bypass permissions mode. Removing both modes keeps the question for every site. On the **Capabilities** page, Elena turns off **Allow Auto mode** and turns on **Disable bypass permissions mode**. She makes the same two changes in any permission policy that sets them.

The setup has a cost: the safety classifier then no longer reviews Claude's actions on a site.